Hannah's pet supply store lists a dog bed at an awkward figure that ends in odd cents. A rounder number would look cleaner on the graphic, and she asks whether the post can just show that.

The social-content-engine skill in Anthropic's small-business plugin rules it out. Claude is told to state only a price that the Shopify connector actually returned, and to carry it through unchanged by copying the number from the API response. It is not to round the price, convert it or infer a sale price. The skill's reasoning is that a wrong price in a public post is the most expensive error it can make, because the owner cannot quietly fix it after a hundred people have seen it. The dog bed's caption or price slot therefore shows the value of `variants[].price` exactly as Shopify returned it.